A catalog maintainer spends her week tidying records in Port. Viewing them from Claude would help a little, but her real question is whether she could also add and change records there, and for which kinds of object.

The tool list of the Port IO plugin in the Claude marketplace answers this. Four Port object types have both a list tool and an upsert tool, where "upsert" is the usual term for creating a record or updating it if it already exists:

```
blueprints:  list_blueprints   upsert_blueprint
entities:    list_entities     upsert_entity
scorecards:  list_scorecards   upsert_scorecard
actions:     list_actions      upsert_action
```

The list names are plural and the upsert names are singular. Integrations differ: Port IO's 12 tools include `list_integrations` but no matching upsert tool. Her editing work on blueprints, entities, scorecards and actions therefore has a named tool for each type.